**`external` and `internal` in `safeguards_storage`**

`external` and `internal` are two options of `inference_data_privacy.safeguards_storage` in the `anthropic_beta_workspace` data source of the Anthropic Terraform provider. Under `external`, the data that Anthropic's safeguards systems retain goes to the External Storage named by `external_storage_id`. Under `internal`, there is no External Storage, and the data goes to Anthropic's storage or, on a cloud provider's platform, to that provider's storage. The attribute is read only when `betas` holds `efs-2026-10-01`.

```hcl
data "anthropic_beta_workspace" "example" {
  workspace_id = var.workspace_id
  betas        = ["efs-2026-10-01"]
}

output "external" {
  value = data.anthropic_beta_workspace.example.inference_data_privacy.safeguards_storage.external
}
```